`betas` is the SDK parameter that carries the beta header for an earlier version of Claude's computer use tool. Pass `computer-use-2025-11-24` through it for `computer_20251124`, or `computer-use-2025-01-24` for `computer_20250124`, and make the call through the SDK's beta namespace. The name varies by language: C# and Go use `Betas`, Java uses `.addBeta()`, and Rust uses `.add_beta()`. The header is required by the computer use tool alone; bash and text editor tools in the same request don't need it.